The finance lead at a software company notices that her firm already has a spending commitment with Anthropic. The legal department is now asking for an AI tool from another vendor, and she wants to know whether that purchase has to be treated as entirely separate.

The "Buy agents and products" part of the Claude Marketplace bears on this. It sells Claude-powered software made by Anthropic's partners, including legal, finance and engineering tools. According to the marketplace, these tools can count toward a customer's existing Anthropic commitment. So before buying elsewhere, she can look at claude.com/marketplace under "Buy agents and products" and see whether a partner's legal tool built on Claude meets the department's need.